# Logs, secrets and the task definition for Claude apps gateway on ECS Fargate

Claude apps gateway is a private HTTPS endpoint that developers sign in to through their identity provider, so that their Claude Code sessions reach Claude models without model credentials on their machines. Anthropic's AWS walkthrough is a working example for customer-managed infrastructure, not a supported production deployment.

The gateway writes both audit events and operational logs to stderr, so one CloudWatch log group collects both. CloudWatch keeps logs forever unless retention is set in a separate call. The 90 days below should match your audit retention policy.

```bash
aws ecs create-cluster --cluster-name claude-gateway
aws logs create-log-group --log-group-name /ecs/claude-gateway
aws logs put-retention-policy --log-group-name /ecs/claude-gateway \
  --retention-in-days 90
```

An ECS task definition describes the container to run. This one, `claude-gateway-task.json`, names an execution role and a task role, exposes port 8080, and injects three AWS Secrets Manager secrets as environment variables, each referenced by ARN in `valueFrom`.

```json
{
  "family": "claude-gateway",
  "networkMode": "awsvpc",
  "requiresCompatibilities": ["FARGATE"],
  "cpu": "1024",
  "memory": "2048",
  "runtimePlatform": { "cpuArchitecture": "X86_64", "operatingSystemFamily": "LINUX" },
  "executionRoleArn": "arn:aws:iam::<account-id>:role/claude-gateway-execution",
  "taskRoleArn": "arn:aws:iam::<account-id>:role/claude-gateway-task",
  "containerDefinitions": [
    {
      "name": "gateway",
      "image": "<account-id>.dkr.ecr.<region>.amazonaws.com/claude-gateway:<version>",
      "portMappings": [{ "containerPort": 8080 }],
      "secrets": [
        { "name": "GATEWAY_JWT_SECRET",   "valueFrom": "<gateway-jwt-secret ARN>" },
        { "name": "OIDC_CLIENT_SECRET",   "valueFrom": "<gateway-oidc-client-secret ARN>" },
        { "name": "GATEWAY_POSTGRES_URL", "valueFrom": "<gateway-postgres-url ARN>" }
      ],
      "logConfiguration": {
        "logDriver": "awslogs",
        "options": {
          "awslogs-group": "/ecs/claude-gateway",
          "awslogs-region": "<region>",
          "awslogs-stream-prefix": "gateway"
        }
      }
    }
  ]
}
```

Registration takes one command:

```bash
aws ecs register-task-definition --cli-input-json file://claude-gateway-task.json
```